The Yardi Deal Manager plugin for Claude, a commercial leasing plugin in the Claude marketplace, provides six deal tools. Each name starts with `dm_deals_get_`, and deals form the largest group among the plugin's 14 listed tools:

```
dm_deals_get_active_deals
dm_deals_get_deal_activities
dm_deals_get_deal_economics
dm_deals_get_deal_id
dm_deals_get_deal_information
dm_deals_get_deal_stage_history
```